The `ip-clause-review` skill, part of the `ip-legal` plugin in Anthropic's claude-for-legal repository, labels Step 2 of its workflow, the assignment gap check, as the highest priority. The step applies to employment agreements, consulting agreements, statements of work (SOWs), work-for-hire contracts, and any other agreement in which the company should be receiving an assignment of the counterparty's IP in work product. For those documents, the skill instructs Claude to check the assignment language first.